Adding a user to an organization, removing a user from it, and changing a user's role inside it can all be reported under one activity type in Anthropic's Compliance API. Every such entry from `GET /v1/compliance/activities` includes `user_id` and `user_email`, required fields that point to the user whose role changed. The type that spans these three situations is `claude_user_role_updated` (schema object `ClaudeUserRoleUpdated`), and it can be requested on its own:

```
GET /v1/compliance/activities?activity_types[]=claude_user_role_updated
```